**Q: My script that reorders RBAC Groups for Claude Code managed settings occasionally fails with 409. What should it do?**

Read the order again and retry. When you reorder RBAC (role-based access control) Groups with `POST /v1/organizations/claude_code/managed_settings/configuration`, you send the new `rbac_group_order` together with the `rbac_group_order_version` from the read that the change is based on:

```json
{
  "rbac_group_order": ["rbac_group_012rppKaSVsmTo6NqRDXQXNF"],
  "rbac_group_order_version": "<version from your read>"
}
```

A `409` means that the order has changed since that read, so the version you sent is out of date. Have the script fetch the current order and version, rebuild its change on top of them, and send the request again. This applies to the Claude Code Managed Settings API, a beta for Claude Enterprise organizations only that requires the header `anthropic-beta: ce-claude-code-managed-settings-2026-10-06`.